**Can I call `resources/list` on an MCP server for just one folder, like `ls` on a directory?**

No. In the Model Context Protocol, `resources/list` is a flat operation. Hierarchy-aware listing scoped to a URI is something the MCP Filesystems Working Group charter plans to investigate. The scope covers an operation that enumerates one level below a given URI, comparable to `readdir`, and traversal of an entire subtree. The group will also look at how both of those relate to the existing flat `resources/list`. Any result would arrive through an Extensions Track SEP from the working group.